**Keeping a long Claude Code session moving: changes in 2.1.233 and 2.1.234**

Claude Code, Anthropic's agentic coding tool for the terminal, can be held up during long work by a usage limit, a stuck background task, a fatal error or a runaway build. Versions 2.1.233 and 2.1.234 addressed each of these.

Usage limits were handled in 2.1.234. From that release, Claude Code continues a session automatically when a claude.ai usage limit resets. The behavior can be turned off in `/config`, under "Continue automatically at usage limit".

The `/goal` command gained two behaviors in the same release. When a turn dies on an unrecoverable error, such as revoked auth, an exhausted credit balance or a context overflow, the goal clears itself with a notice instead of staying armed. When background tasks keep a goal waiting for 30+ minutes, Claude checks in on them instead of waiting indefinitely. Setting `CLAUDE_CODE_GOAL_CHECKIN_MINUTES=0` opts out of the check-in.

Runaway builds were covered one release earlier. Version 2.1.233 added opt-in memory cgroup support for Bash tool commands on Linux, controlled by `CLAUDE_CODE_TOOL_MEMORY_LIMIT`, so that such a build can't stall the session. That release also added `CLAUDE_CODE_WEBFETCH_CACHE_TTL_MS`, which configures the TTL (time to live) of the WebFetch session URL cache; the default stayed at 15 minutes.

A user watching the session can also adjust it while it runs. Since 2.1.234, `/permissions` can be opened while Claude is working, and rule changes apply to the rest of the current turn. `/add-dir <path>` can likewise be used mid-work. In the fullscreen TUI (terminal user interface), the `/add-dir`, `/autocompact`, `/theme`, `/help`, `/config` and `/advisor` dialogs open mid-turn.